**Which failures in a streaming Claude tool runner are worth sending again, and how do I tell them apart in TypeScript?**

Test the error's class. With `client.beta.messages.toolRunner` and `stream: true`, two situations throw something other than `Anthropic.APIError`: tool-input JSON that the SDK cannot parse, and a connection that drops mid-stream. Both call for re-issuing the turn. Anything that is an `Anthropic.APIError` should be rethrown.

```typescript
} catch (err) {
  if (err instanceof Anthropic.APIError) throw err;
  // unparseable tool input or dropped connection: re-issue the turn
  runner = client.beta.messages.toolRunner({ ...runner.params });
}
```

`runner.params` holds the conversation so far, so the new runner picks up from there. Add a cap on consecutive failures too, and rethrow any error that your own code raised on purpose to stop on a cut-off tool input.